`client.beta.messages.create` is the beta counterpart of `client.messages.create` in the Anthropic Ruby SDK. Requests that use a Claude API beta feature go through it or another `client.beta` method, because only those methods accept the `betas:` argument, the array that names the beta features in use. On the non-beta path, `betas:` is not valid. This example enables the task budgets beta for Claude Opus 5.6.

```ruby
response = client.beta.messages.create(
  model: :"claude-opus-5-6",
  max_tokens: 16000,
  output_config: { task_budget: { type: :tokens, total: 64_000 } },
  messages: [{ role: "user", content: "Review this plan" }],
  betas: ["task-budgets-2026-03-13"]
)
```